Section 6, "Study Intervention," of the NIH/FDA protocol template in Anthropic's Clinical Trial Protocol skill is where a protocol describes the intervention being tested for safety and effectiveness, together with any control product used in the trial. The heading itself stays empty, since the template instructs that no text is to be entered there. The same instruction applies to Section 6.1, "Study Intervention(s) Administration." Content for both belongs under the relevant subheadings below them.